**Q: Before running someone else's Compose file I like to audit it. What does the Claude MCP tunnels quickstart pull, mount and restart?**

The `docker-compose.yaml` in the quickstart for MCP tunnels (research preview on Claude Platform) pulls three images:

- `us-docker.pkg.dev/anthropic-public-registry/images/mcp-proxy` for the proxy, pinned by sha256 digest.
- `cloudflare/cloudflared`, likewise pinned by sha256 digest.
- `python:3.13-slim` for the sample server, referenced by tag.

No mount is writable. The proxy config, the `./data` directory and `hello_server.py` all end in `:ro`. As for restarts, the `mcp-proxy`, `cloudflared` and `hello-mcp` services each carry `restart: unless-stopped`.